Turning triaged vulnerability findings into proposed code changes means producing one candidate diff per finding and having each diff examined by an independent reviewer agent. The work begins from the output of triage, the step that deduplicates findings and ranks them for fixing. In Anthropic's `defending-code-reference-harness` repository, the tool that does this is the patch skill.